Before choosing a model for a board-game rules helper, a developer lists one requirement: short lookups must be answerable without Claude reasoning first, using a feature that isn't experimental.

Turning off thinking on the Messages API is a stable feature, available on these models:

- Opus: Claude Opus 5, Claude Opus 4.8, Claude Opus 4.7, Claude Opus 4.6 and `claude-opus-4-5-20251101`
- Sonnet: Claude Sonnet 5.5, Claude Sonnet 5 and Claude Sonnet 4.6
- Haiku: Claude Haiku 5.5 and `claude-haiku-4-5-20251001`

Claude Sonnet 5.6 isn't on the list, since it always thinks. A request sets `thinking.type` to the value its model accepts: `"between_tools"` for Claude Sonnet 5.5, `"disabled"` for Claude Haiku 5.5 and Claude Opus 5, each at `high` effort or lower. The feature is eligible for zero data retention (ZDR), with restrictions applying to Covered Models.